**We retry every 404'd `claude_artifact_version_...` and `claude_gen_file_...` ID nightly, and the backlog keeps growing. When can we give up on one?**

Let the originating chat decide. Look it up with the Compliance API's Get chat messages call. If its `deleted_at` is populated, or a `claude_chat_deleted` activity names it, the content is gone and you should remove the ID from the queue.

If the lookup returns 404 as well, switch to the chat-not-found fix: confirm the chat ID against a recent `claude_chat_created` or `claude_chat_viewed` activity. A recent one means a hard delete or an organization outside your key's scope. Retention-policy deletions record no `claude_chat_deleted` activity, so don't wait for one.